**Q: After I unpause, will my agent's background build and the logs it was writing still be there? This is self-hosted Claude Managed Agents.**

No. Pausing ends the sandboxes that belong to the agent's sessions, and unpausing doesn't reverse that. Three things are lost and stay lost: the processes that were running in those sandboxes, their logs, and any files stored outside a `/workspace` volume. Your background build counts as a process, so it won't resume when the agent is unpaused.

Whether a session was doing anything makes no difference. A session sitting idle at the moment of the pause loses its sandbox exactly as a busy one does, so treat a pause as destructive for all of the agent's sessions.